A logistics company is building a dispatch agent that looks up a delayed shipment, reads the carrier's status and then decides whether to reroute it. The team buys its models through Claude Models on Google Cloud (Google managed) and wants to know which ones can reason after each lookup.

Interleaved thinking, which is reasoning between tool calls, fits this job. On that platform, and equally on Microsoft Foundry (hosted on Anthropic), it is available through the Messages API on these models:

* Claude Fable 5.2, 5.1 and 5
* Claude Mythos 5.2, 5.1 and 5
* Claude Opus 5.6, 5.5, 5, 4.8, 4.7 and 4.6
* Claude Sonnet 5.6, 5.5, 5 and 4.6
* Claude Haiku 5.5

With these models the feature is part of adaptive thinking and is on by default in the Messages API, so the dispatch agent needs no beta header.